**Q: We run Claude through Bedrock. I priced our eval with the Claude API's per-token rates, since it's the same model. Fine?**

Redo it with the rates of the provider that actually serves your requests. First-party Claude API prices shouldn't be assumed to hold on Bedrock, Vertex or another provider, so look up that provider's per-token prices and multiply your summed `usage` counts by those.

Also price cached reads separately from ordinary input. Tokens read from the cache cost much less than base input tokens, so charging them at the base rate would inflate the estimate. The cache read price differs by model, which means you should use the figure for the specific model in your eval.